API keys on Claude Platform are secrets: you create one, and your code sends it along with each request. Two kinds exist, and each takes its name from its main job. The Developer API key is for the APIs that call Claude, such as Messages. The Admin API key is for the APIs that manage and report on an organization, and it can't be used to call Claude.